Nothing about reasoning was ever configured in a wedding planner's toast-drafting tool: the Claude API request had a prompt, an output limit and no `thinking` field. After the move from Claude Sonnet 4.6 to Claude Sonnet 5, some toasts stop before the closing line.

The identical request behaves differently on the two models. Claude Sonnet 4.6 ran a request lacking `thinking` without any thinking. Claude Sonnet 5 runs it with adaptive thinking, in which thinking is triggered by the model, because that mode is now on by default.

This affects `max_tokens`, which is a hard limit on total output: thinking and response text are counted together. A value chosen when only the toast had to fit now has to cover both. Any workload that ran without thinking on Claude Sonnet 4.6 should have its `max_tokens` revisited as part of the migration to Claude Sonnet 5.